A security architect is drawing the path of a Claude request and has left an empty box labeled "scanner" between the laptop and the model. He has searched the Config page for a switch that reads content in transit and blocks it.

Claude for Government does not include an inline content-inspection or DLP (data loss prevention) gate, so the box comes out of the diagram. Two inspection points are available. The first is the agency's own network proxy, which sees the traffic routed through it. TLS inspection at the proxy should work, and the agency should validate it in its environment before rollout. The second is Claude Desktop's OpenTelemetry export, set up with **Telemetry endpoint** on the Config page. It sends tool-call metadata (tool name, connector, outcome, duration, and approval status) to the agency's collector for after-the-fact review.